**Q: Where do I edit Claude Tag's channel instructions? I changed them once before and the thread I was in didn't seem to notice.**

Select the Configure link under any Claude reply in the channel. It opens the channel's settings page, where the channel instructions, the rules Claude Tag reads in every new thread, are edited. What you saw last time is expected: edits to the instructions apply to new threads, so start a fresh thread to test the change. By default, anyone in the channel who is a member of your Claude organization can edit the instructions, although an admin can make the page read-only for members. If it is locked, ask whoever manages Claude Tag for your channel.